Some RBAC Groups in a Claude Enterprise organization have members that the Claude API is unable to change. Those are the groups provisioned by an identity provider, and their source type is `"scim"`. An administrator who wants to drop a User from such a group will not get there with Remove RBAC Group Member, the DELETE call on `/v1/organizations/rbac_groups/{rbac_group_id}/members/{user_id}`, since API modification of membership is excluded for identity-provider groups. The RBAC Groups API as a whole is limited to Claude Enterprise.